Creating a contact, managing a lead, prepping a listing and launching a campaign are the four kinds of work that one Claude Marketplace entry names as its uses. The entry is Cloze MCP, for Cloze Relationship Management, and its claim is that a user can carry out each of these tasks through a single route, the Cloze MCP Server.